`OfContainers` and `OfString` are the two ways to fill `anthropic.MessageCreateParamsContainerUnion`, the union behind a request's `Container` field in the Anthropic Go SDK. `OfContainers` loads Agent Skills and, on a later request, carries the container's `ID` beside the same skills. `OfString` passes back only a container id and is for requests with no skills. Both are non-beta.

```go
withSkills := anthropic.MessageCreateParamsContainerUnion{
    OfContainers: &anthropic.ContainerParams{Skills: skills},
}
noSkills := anthropic.MessageCreateParamsContainerUnion{
    OfString: anthropic.String(id),
}
```